The initiating-coverage skill in Anthropic's anthropics/financial-services repository ends Task 5 (Report Assembly) with a final verification of the finished DOCX report. It checks four counts: 30-50 pages, 10,000-15,000 words, 25-35 embedded charts and 12-20 tables. It then confirms that all citations are clickable hyperlinks and that the numbers in the report match the financial model exactly.